**Q: Which roles do I need to ask our Google Cloud admin for so I can set up the access boundary for Claude Tag?**

Creating and binding a Principal Access Boundary policy need different roles. That policy is the optional control that limits Claude Tag's Google Cloud identity to the organization, folders, or projects you list.

* **To create it**: `roles/iam.principalAccessBoundaryAdmin` on the organization.
* **To bind it**: `roles/iam.principalAccessBoundaryUser` on the organization, plus a role for the principal set you're binding to.

The principal set is the one holding the identity Claude acts as. That's the workload identity pool's set when the connection has no service account, and the set of the service account's project when it has one.